**What's the little clock in the Claude prompt box in VS Code? Is my session about to time out?**

The clock icon in the prompt box of the Claude Code VS Code extension tracks the prompt cache, specifically when that cache expires. Once it has expired, Claude's next response can be slower and more expensive, so the icon tells you when a response can cost more.

It's one of two indicators in the prompt box. The other is the context indicator, which shows how much of the context window you've used and appears by default once that's more than half.